**`fetch_doc`: a templated resource in the MCP Python SDK**

`fetch_doc` illustrates a templated resource, a Model Context Protocol (MCP) resource whose URI includes a parameter. Registered at `docs://documents/{doc_id}` with the `text/plain` MIME type, it returns the text of a single document. The function first checks whether `doc_id` is in `docs`, the mapping of IDs to document text. An unknown ID raises a `ValueError` that names the missing ID, and a known ID returns `docs[doc_id]`.

```python
@mcp.resource(
    "docs://documents/{doc_id}",
    mime_type="text/plain"
)
def fetch_doc(doc_id: str) -> str:
    if doc_id not in docs:
        raise ValueError(f"Doc with id {doc_id} not found")
    return docs[doc_id]
```